CloudFormation and Terraform, two of the setup options that the Claude Console offers for Enterprise Frontier Safeguards (beta) customer-owned storage on Amazon S3, build the IAM roles together with the rest of the setup. Deploying the stack or applying the Terraform file creates the bucket, its KMS key, and all seven roles that give Anthropic access. No further command is needed for the roles. The third option, **Your own tooling**, is the only one in which you create the roles yourself.